Two of the FactSet tools offered for Claude have names ending in "Screener": `FactSet_FundsScreener` and `FactSet_CompanyScreener`. A user looking through the tool list for fund-related names will also find `FactSet_FundsETF` there. All three come with the same Claude marketplace listing for FactSet's financial data and analytics, which is titled FactSet AI-Ready Data.